COOP/COEP headers are the first fix that the partner-built Zoom plugin for Claude gives for SharedArrayBuffer and gallery view problems in Zoom Meeting SDK Web apps. Its reference says to serve the app with the required COOP/COEP headers so that `crossOriginIsolated`, the value a browser reports for cross-origin isolation, can become true. This step heads a list of three actions in the reference "Web: SharedArrayBuffer and Gallery View".